**Design note: what the agent sees in a plugin eval run**

In Claude Code v2.1.269 or later, `claude plugin eval` tests a plugin by giving a case's prompt to an agent and grading the outcome. This note describes the environment that the agent works in and what it implies for case authors.

*A fresh workspace per run.* The agent under test is a `claude -p` child process with the plugin loaded. It starts in a temporary working directory, with a temporary home directory and a temporary Claude Code configuration.

*No personal setup.* The author's user settings file, hooks, `CLAUDE.md` files, MCP servers, other installed plugins, memory and skills don't load. A case that depends on a skill, agent, hook or MCP server needs it shipped in the plugin being tested. A case's `scaffold_script` can't fill that gap, because it supplies files and git state only.

*No view of the test.* The eval directory is unreadable from inside a run. Claude can't open the case definition's prompt, look at the graders that will score it, or browse sibling cases.

*Partial network limits.* The network sandbox covers shell commands and nothing else:

| Path to the network | What applies |
| :- | :- |
| Shell commands you grant | The sandbox's network rules |
| A `WebFetch(domain:…)` grant | Reaches that domain directly |
| The plugin's own hooks | Can reach any host |
| The plugin's real MCP servers | Can reach any host |

An author who grants no shell or fetch tools has therefore not taken the run offline, since the plugin's hooks and real servers keep their access.